**Do custom limits for Claude Sonnet 5.5 cover the newer model?**

They do on the Claude API, where an organization's rate limits for Claude Sonnet 5.5, custom ones included, are the same limits that Claude Sonnet 5.6 draws on. That doesn't make a single large cutover advisable. A busy workload should be transferred in stages, with volume on the new model raised over time, because one limit isn't shared between the two: Claude Sonnet 5.6 has its own ramp limit.